**Does "MDM only" on a Claude Desktop setting mean I need device management to use it?**

No, the label is broader than it sounds. In Claude Desktop on third-party (3P) deployments, a key labeled "MDM only" can be set in an MDM (mobile device management) profile or in the local configuration file. What it rules out is delivery from a bootstrap server, the endpoint that returns per-user configuration: Claude Desktop ignores the key in that server's response.

One stricter case exists. If a key's description says "MDM profile only", the local configuration file can't set it either, which leaves the MDM profile as the one place for it.